Getting an alert when Claude spending crosses a threshold, checking how well prompt caching performs, and watching token consumption from day to day all depend on historical usage and cost data. So do charging expenses back to each workspace and handing finance a CSV file. For Claude Console organizations, these are the common uses of the legacy Usage and Cost API, and the Claude Cookbook shows detailed implementations. A new integration should be built on the Usage and Cost Analytics API, which is in beta.